**Q: I came across "HubSpot Skills - Automations.app" while browsing for Claude add-ons. What is it, and which parts of HubSpot does it cover?**

HubSpot Skills - Automations.app is a plugin listed in the Claude marketplace. It provides Agent Skills for working with HubSpot, and its stated coverage spans nine areas: the HubSpot CRM, lifecycle stages, audience segmentation, marketing email, campaigns, workflows, sales pipelines, Service Hub tickets, and revenue reporting. Individual skills in the plugin carry names that begin with `hubspot-`, such as `hubspot-crm-data-quality`, `hubspot-deals-and-forecast`, and `hubspot-email-performance`. The marketplace listing has an "Add to Claude" button.